**Decision guide: how much to build, and which tools to grant, for a bug-finding agent**

Two choices shape an agent that searches source code for memory-safety bugs. The Claude Cookbook vulnerability detection agent (Python, Claude Agent SDK, model `claude-opus-4-7`) is the reference for both.

**Choice 1: raw Messages API or Agent SDK?**

- With the raw Messages API, you write the loop yourself as `while stop_reason == "tool_use"`, and you implement your own file tools.
- With the Claude Agent SDK, you call `query()` once. Claude Code then explores, reads and reasons unaided, using the built-in `Read`, `Grep` and `Glob` tools.

Pick the SDK when the goal is to avoid hand-rolling the loop and the file access.

**Choice 2: read-only agent or agent with a shell?**

*Read-only* is what the notebook uses. Its find agent is given these two arguments in `ClaudeAgentOptions`:

```python
allowed_tools=["Read", "Grep", "Glob"],
disallowed_tools=["Bash"],
```

`Bash`, `Write` and `Edit` are withheld, so the agent can inspect the source tree and nothing more. Its findings come from reading and reasoning about code, not from running it.

*With a shell* is what a production version would use. Adding `"Bash"` to `allowed_tools` lets the agent compile the target with `-fsanitize=address` and confirm each crash. That configuration belongs inside a locked-down container, which is the reason the notebook itself stays read-only.

If you have no locked-down container, keep the read-only settings. If you have one and want every reported crash confirmed, grant `Bash` there. Either way, any real target requires authorization to assess the code; the notebook ships a small C file with planted bugs for practice.